A reviewer reading a draft protocol asks the sponsor's team two questions. Would the main result hold if it were analyzed differently? And now that a second main outcome has been added, does the testing plan change?

The clinical-trial-protocol skill in Anthropic's anthropics/healthcare repository speaks to both. For the primary efficacy endpoint, it lists four sensitivity analyses, which re-run the analysis in other ways: per-protocol (participants who completed the study without major protocol deviations), complete case, alternative missing data methods, and unadjusted.

On the second question, the plan does change. The skill's general approach in subsection 9.4.1 applies no multiplicity adjustment, meaning no correction for running several tests, to the primary endpoint. When there are multiple primary endpoints, however, subsection 9.4.2 requires the protocol to specify a multiplicity adjustment method or a hierarchical testing order.